**Q: Somebody told me Claude Managed Agents for Amazon Bedrock is only meant for government agencies. True?**

A: It isn't. Anthropic says Claude Managed Agents for Amazon Bedrock can serve any industry. What Anthropic does add is that public sector teams in particular will find it effective at putting agents to work. The example tasks it gives for those teams are preparing benefits cases for staff review, document processing and IT modernization, all under the AWS security controls they already run. The service, operated by AWS and announced in public preview, lets Bedrock customers build autonomous agents with Claude.